`mcp.max_result_bytes` is one of the MCP server settings for a self-hosted Claude Managed Agents server. It affects how much the server stores of a result returned by a Model Context Protocol (MCP) tool. The server stores up to 8 MiB of such a result, and lowering `mcp.max_result_bytes` makes it store less.